`compact_20260112` belongs to compaction, the Claude API feature that summarizes, and it goes with the beta `compact-2026-01-12`. It should not be confused with `clear_tool_uses_20250919` or `clear_thinking_20251015`. Those two are context editing strategies, used with the beta `context-management-2025-06-27` to remove old tool results and thinking blocks, and neither of them is a compaction type.